A YAML heredoc holding `model`, `max_tokens`, `thinking`, `tools` and `messages` is enough to send a Claude API request from a shell script. When `thinking` has `type: enabled` and a `budget_tokens` value, Claude Sonnet 4.6 thinks between tool calls (interleaved thinking) once the `interleaved-thinking-2025-05-14` beta header is added, though the header is deprecated on that model. In the `ant` CLI, the command that sends it is `ant beta:messages create` with `--beta`.

```bash
ant beta:messages create --beta interleaved-thinking-2025-05-14 <<'YAML'
model: claude-sonnet-4-6
max_tokens: 16000
thinking:
  type: enabled
  budget_tokens: 10000
tools:
  - name: calculator
    description: Perform arithmetic calculations.
    input_schema:
      type: object
      properties:
        expression:
          type: string
          description: The math expression to evaluate.
      required:
        - expression
messages:
  - role: user
    content: "What's the revenue from 150 units at $50 each?"
YAML
```